**Q: Checking my notes on TRES Finance: Contacts counts as an ACCOUNTS report, but Chart of Account is filed under GENERAL despite its name. Is that right?**

That matches the catalog in the `tres-report-create` skill of the TRES Finance plugin for Claude Code. Reports there have an `entitiesType`, their category, and an `exportFormat`, the value passed to trigger the export.

The ACCOUNTS reports are Organization Wallets (`INTERNAL_ACCOUNTS`), Contacts (`CONTACTS`) and Third Party Addresses (`THIRD_PARTY_ADDRESSES`). The GENERAL reports are Chart of Account (`CHART_OF_ACCOUNT`), ERP Rules (`ERP_RULES`) and Connected Custodians (`CONNECTED_CUSTODIANS`). Both categories are triggered with the same GraphQL query, `internalAccount`.